**Q: If we pick good enough AI technology for our R&D group, adoption should mostly take care of itself. True?**

Anthropic's Enterprise AI Transformation Guide for Life Sciences argues otherwise. It states that "technology alone cannot drive adoption in science," because people and scientific workflows have to evolve alongside the technology. Change management is the work of helping them do so, and the guide warns that organizations treating it as an afterthought struggle with adoption. The struggle is especially pronounced, in the guide's account, when scientists see AI as adding work rather than removing it. Choosing a strong tool is therefore only part of the job, and the guide expects the human and workflow side to be planned deliberately.